**Q: Isn't `high` the effort you get automatically? I left it unset for Claude Sonnet 5.6 in my Java client on that assumption.**

That default belongs to Claude Opus 5. When a request names no effort, the Claude API picks a level by model:

- Claude Opus 5 runs at `high`.
- Claude Opus 5.5, Claude Opus 5.6 and Claude Sonnet 5.6 run at `medium`.

Your Sonnet 5.6 calls have therefore been running at `medium`. Effort is the setting that controls thinking depth on those three models, where thinking is always on. To get high effort from any of them, state it on the `MessageCreateParams` builder:

```java
import com.anthropic.models.messages.OutputConfig;

.outputConfig(OutputConfig.builder()
    .effort(OutputConfig.Effort.HIGH)
    .build())
```